**Telling the Plugins API which Plugin to delete**

A deletion request in a Claude Enterprise organization picks its target through the URL path. The Plugin's ID, a string that begins with `plugin_`, goes at the end of the path:

```
DELETE /v1/organizations/plugins/plugin_01JyHfbRkZvD1gW7oTqXc3Ne
```

No other path parameter exists on this Plugins API endpoint, which is named Delete Plugin and removes the Plugin permanently. The final segment of the path is the parameter called `plugin_id`.